**Q: How does Claude in Chrome get into my Gmail for an inbox cleanup? And what can it actually see?**

Claude in Chrome works inside your own Gmail session, the one you have signed in to in the browser. For that reason, log into your Gmail account before you start the Claude in Chrome session.

Within that session Claude can do three things that matter for a cleanup: read the content of emails, see information about who sent them, and check whether you've opened a message. The last ability is what makes a criterion like "newsletters I haven't opened in 3+ months" workable, while sender information lets Claude organize its list of flagged emails by sender.